A lever, in a Claude cost-reduction search, is one axis that can be changed, such as the prompt, the effort level or the model. Each round moves exactly one of them and uses a frozen arm. A round that lowers effort, for example, does not also rewrite the prompt. The reason is attribution: when a single axis has moved, a win or a regression in the eval results can be traced to that change.